**After a repository transfer, a saved Bundle list can fail**

Moving a repository to another connected GitHub organization can break your saved copy of a Claude Tag Bundle's list in the same way a plain rename does, with a `400`. The response then offers a mapping from old names to current ones in `error.details.current_names`, so you can swap them in and try again. That error is `repository_renamed`. Renaming the GitHub organization itself is different: its old `owner/*` entry produces `repository_not_available`. Both errors belong to the Claude Tag API (beta, Claude Enterprise organizations only).